Delete Workspace Member, a beta organization endpoint of the Claude API, has two path parameters, and both are strings. The first, `workspace_id`, is the ID of the Workspace. The second, `user_id`, is the ID of the User to remove from it. They appear in the URL in that order:

```
DELETE /v1/organizations/workspaces/{workspace_id}/members/{user_id}
```